**Q:** My importer fills `display_name` from a spreadsheet "notes" column when it creates Claude Tag Bundle credentials. Some notes are empty and some run over several lines. Will that work?

**A:** Not for those rows. The Claude Tag API (in beta, for Claude Enterprise organizations only) requires `display_name` and puts three limits on it: the name has to fit on one line, it can't be blank, and it can't include the text `sk-ant-`. Empty notes break the second rule and multi-line notes break the first. Have the importer collapse line breaks, supply a fallback such as `Cloud Storage reports` for empty cells, and check for `sk-ant-` before sending. When the API refuses a field on an add request, it stores nothing for that request.